# Routing Table: Matching a Question to a Compliance API Endpoint

Questions about a Claude Enterprise organization tend to be about structure, configuration, or history, and the Claude Compliance API answers each kind in a different place.

| Question | Where to look |
| --- | --- |
| Which organizations are linked? | List organizations |
| Who belongs to one of them now? | List organization users |
| What built-in level does a member hold? | `organization_role` on the user record |
| Which custom roles are defined or assigned? | List roles |
| Which groups exist, and who is in them? | The group and group-member endpoints |
| Which settings are in force for one organization? | The effective-settings endpoint |
| What did a removed member do? | Activity Feed |

**Structure.** The first five rows are the directory. Groups there are role-based access control (RBAC) groups or groups provisioned through SCIM (System for Cross-domain Identity Management). `organization_role` is one of `user`, `managed`, `claude_code_user`, `developer`, `billing`, `membership_admin`, `admin`, `owner`, or `primary_owner`. It applies within the listed organization and reveals nothing about custom RBAC assignments.

**Configuration.** Effective settings complement the directory by returning the data-privacy, security, and capability settings that actually apply.

**History.** The user list contains active members only, and a removed user disappears from it at once. That person's activity remains queryable in the Activity Feed by the same `user_...` ID for the full retention window.

**Changes to the tree** have two routes. One is to relist `/v1/compliance/organizations` periodically, following `next_page` through every page on each pass. The other is to watch the Activity Feed for `org_join_proposal_decided`, `org_parent_join_proposal_created`, `org_deleted_via_bulk`, and `org_deletion_requested`.